Makebox Ghl is the connector included in the Email Marketing for GoHighLevel plugin, a MakeBox plugin listed in the Claude marketplace on claude.com. It connects to `mcp.makebox.ai`. In the plugin's list of what is included, Makebox Ghl appears alongside seven skills, among them `write-email-campaign`, `schedule-email-campaign` and `check-email-results`.